**Can a batched request continue a server-stored conversation?**

A developer who submits work to the Claude API through Message Batches can't shrink those requests by having the server remember earlier turns through the `thread` field. Leave `thread` out of batched requests and include the conversation's messages in each one. The feature that doesn't work with batches is message threads, the Messages API beta enabled by the `message-threads-2026-08-12` header, where a continue request refers back to `previous_message_id`.